**Limiting how often a script runs in a Claude Code session**

Allowing `deploy.sh` no more than two calls per Claude Code session takes the JSON object `{"deploy.sh": 2}`, supplied as the value of `CLAUDE_CODE_SCRIPT_CAPS` while `CLAUDE_CODE_SUBPROCESS_ENV_SCRUB` is also set. Claude Code looks for each key as a substring of the command text and enforces the integer beside it, so `./scripts/deploy.sh $(evil)` uses up a call despite the shell expansion. Treat the cap as defense in depth: invocations fanned out at runtime by `find -exec` or `xargs` escape detection.